# Questions about uploaded, synced and member-created items in Claude's organization settings

These answers cover the plugin and skill settings that Owners of Claude Team and Enterprise organizations use under **Organization settings** for claude.ai and Cowork.

**How can I tell how a version arrived?**
Select the item's row on the **Inventory** tab of **Plugins & skills** or on the **Plugins** page. For uploaded and synced items, every version shows its date, who added it, and its route, such as an upload or a GitHub push. Availability, group settings and what the item connects to appear on the same page.

**Why does a colleague see tabs where I see sections?**
The entry point sets the form. The **Plugins** page opens a tabbed view, while the **Inventory** tab opens a page with sections like **Version history** and **Connectors & tools**. The information is the same.

**How do I update an item we uploaded?**
Choose **Upload new version** from the item's menu. That menu's delete option removes the item.

**How do I correct a plugin synced from a repository?**
It can't be reverted, so fix it in the repository and push to the default branch. Then open its marketplace from **Marketplaces** and select **Re-sync**, or **Check for updates** when the button carries that label.

**What do I see for something a member made for themselves?**
Its page gives the creator, the people they shared it with, and any pending or submitted request to publish it.

**What if the security scan didn't pass?**
A scan that warns, fails, or couldn't run produces a notice on the item's page with the result and its reason. **Retry scan**, in the menu on that page, runs it again.